**Q: Quiet night, nothing moved. I gather Anthropic's morning-note skill is fine with a note that basically says so. Right? And what about views that go stale before the bell?**

Right. The morning-note skill in anthropics/financial-services treats "no news" as a valid morning note and suggests the wording "nothing material overnight, maintaining positioning".

For views that may date quickly, the skill tells Claude to time-stamp its takes. Its example is a note written at 6am, which should mention that pre-market conditions may change by the open. Both instructions appear in the Important Notes of the skill's file within the earnings-reviewer agent plugin.